**What one `browser_toolset_20260801` entry declares**

`browser_toolset_20260801` declares 31 member tools through a single entry, with no `name`, in the `tools` array of a Messages API request:

```json
{ "type": "browser_toolset_20260801" }
```

A member tool is one browser operation, such as `navigate` or `left_click`, that Claude can call and your application executes. The `input` of each call is made up of exactly the parameters defined for that member. Where a member has an optional `tab_id` and the call leaves it out, the active tab is the one affected. Four of the 31 members stay disabled until you enable them.